An analyst preparing a quarterly operations report notices that the share of sessions marked as cut short fell after the company upgraded its runners. Nobody changed the cap on how long a session may run.

The version explains it. The company uses Claude Code self-hosted environments, in public beta on Team and Enterprise plans, where a runner executes cloud sessions on company hosts and `--kill-session-after-min` sets the limit. Before v2.1.260, the runner terminated every session that reached that limit and counted each one in `sessions_interrupted_total`.

From v2.1.260, a session released at the limit counts in `sessions_completed_total` as a clean handback. It lands in `sessions_interrupted_total` when it is still on the runner at the end of the `SELF_HOSTED_RUNNER_MAX_LIFETIME_GRACE_MS` grace window and gets terminated. The analyst should note which runner version produced each period's data before comparing the interrupted counts.